**Has anyone outside Anthropic vouched for how Opus 5.5 writes?**

John Ruelas, a staff software engineer at Ramp, did so in a quotation Anthropic published on November 12, 2026. Speaking of Claude Opus 5.5, he said: "It writes like a good colleague, and follows our writing rules. A design spec came out usable with very minimal edits, and when it rewrote one of our prompts I preferred its version to my own." Ruelas gave two concrete cases from Ramp's use: a design spec that needed little editing, and a prompt rewrite he rated above the one he had written himself.